Writing an AppLocker or App Control for Business rule for Claude Desktop on a Claude for Government Windows fleet calls for identifiers that stay the same across app versions and architectures. The `.msix` package has three of them, shared by the offline installer and the download-site package:

| Identifier | Value |
| - | - |
| Publisher display name | Anthropic, PBC |
| Package name | `Claude` |
| Package family name | `Claude_pzs8sxrjxfjjc` |